A shared client wrapper may attach the same generation options to every call, whichever model is selected. If some of those options control how tokens are chosen during generation, the wrapper deserves a look before `claude-sonnet-5-6` is added to it, because Claude Sonnet 5.6 can respond to requests carrying them with a 400 error. The call fails in that case even though the prompt text was never touched. Options of this kind are known as sampling parameters, and the Claude Sonnet 5.6 migration guide covers them among its request requirements.